An organization that turns Claude Tag off, abandons it, or allows its plan to lapse still has its data stored on Anthropic's side. Unless a retention period for sessions is deleting them, transcripts remain along with the rest. Clearing a Slack workspace's data takes a deliberate step: disconnect the workspace, or uninstall the app. The second option carries a warning for Enterprise Grid, where uninstalling doesn't delete the data in every case.